Seeing a `chan_` ID in a response from Claude Platform's project tag endpoints (beta) is expected for one of the two kinds of claude.ai project. Projects are either classic or part of the new projects experience, and it is the second kind whose `chan_` ID comes back in the response. The field that contains it is `claude_project_id`.